**MCP servers in Claude Code: when to connect one**

An MCP (Model Context Protocol) server links Claude Code to an outside system so that Claude can read from it and act on it directly. Without the connection, Claude works only from what you paste. The signal that a server is worth connecting is repeated copying of data into chat from another tool. Issue trackers and monitoring dashboards are typical cases.